**Q: What's a working Python pattern for timing out commands in a persistent shell for Claude's bash tool?**

Run the command in a worker thread and wait on its future with a deadline. Here `session` is your own wrapper for the Claude API bash tool's shell. It exposes `process`, `execute_command` and `restart`, and it launches bash through `subprocess.Popen` with `start_new_session=True`, giving the shell its own process group.

```python
import concurrent.futures
import os
import signal


def execute_with_timeout(session, command, timeout=30):
    with concurrent.futures.ThreadPoolExecutor(max_workers=1) as pool:
        future = pool.submit(session.execute_command, command)
        try:
            return future.result(timeout=timeout)
        except concurrent.futures.TimeoutError:
            os.killpg(session.process.pid, signal.SIGKILL)
            session.restart()
            return f"Error: command did not finish within {timeout} seconds"
```

The 30 seconds is this example's default. `os.killpg` kills the whole group, meaning the shell and every process the command started. Return the timeout string to Claude as a `tool_result` with `is_error` set to `true`.